**Every tool call in a sampling result needs an answer**

A model can ask for one or more tools in a single MCP sampling result, which then carries `stopReason: "toolUse"`. The server replying to it may not skip any of the calls. For a `ToolUseContent` item with `"id": "call_abc123"`, the reply needs:

```json
{
  "type": "tool_result",
  "toolUseId": "call_abc123",
  "content": [
    { "type": "text", "text": "Weather in Paris: 18°C, partly cloudy" }
  ]
}
```

The Model Context Protocol makes this a MUST: one `ToolResultContent` item per call, linked by a matching `toolUseId`. It applies to tool-enabled Sampling, a feature deprecated in protocol version `2026-07-28`.